**If my spell checker crashes during a Claude Code session, Claude Code just keeps relaunching it, right?**

No, it retries only once. Claude Code restarts the external checker (aspell, hunspell, or ispell) after a first failure, whether that happens at startup or later in the session. A second failure in a row ends spell checking in the prompt input until you restart Claude Code.

Slow answers have a separate limit. Whenever the checker needs more than 15 seconds to respond, the words Claude Code was waiting on stay unmarked. After the third slow response, checking stops, and it comes back only when you restart Claude Code.